Evaluations for a Claude customer support chatbot should be detailed and written together with the support team, alongside success criteria that have measurable benchmarks and goals. The metrics fall into two sets. One set judges how well Claude performs its defined tasks, with measures such as response relevance, topic adherence and escalation efficiency. The other set judges the business impact of using Claude for support, through sentiment maintenance, deflection rate, customer satisfaction score and average handle time.